**Q: If MCP is replacing sessions with handles, why didn't SEP-2567 define a way to declare them? It seems like an oversight.**

It was a deliberate scoping decision. SEP-2567 (Sessionless MCP via Explicit State Handles, created 2026-03-11, status Final) leaves a declared handle mechanism out in order to keep the proposal to the minimum needed to remove sessions from the Model Context Protocol. Handles, which are server-minted IDs such as `basket_id` that the model passes between tool calls, can work as ordinary strings in a tool-design pattern. The SEP acknowledges the consequence, that nothing marks a value as a handle to the client or model, and leaves explicit declaration to a possible follow-up proposal.